Outbound traffic from the rack that runs a ski resort's lift-scheduling agent is almost entirely blocked. The developer therefore skips over a pull request in which a colleague attaches a new third-party tool server to the agent, reasoning that the firewall would stop anything unwanted.

That reasoning fails for a self-hosted sandbox in Claude Managed Agents (beta), meaning a setup where the agent's tools run on infrastructure you secure. Your firewall governs the sandbox's traffic, but it does not limit the MCP servers that an agent declares. Managed Agents connects to MCP servers from Anthropic's servers.

The control here is review. The developer should read through every MCP server in the agent's definition and decide whether it belongs there. The review also has to cover any MCP servers that the resort's own application sets for a particular session, since those are a second way servers get attached.